A Westlaw Deep Research cycle ends with a written report, which Claude finds in a field named `answer_text`. After that report is retrieved, no more tool calls are needed, since it is the lifecycle's final output. The condition for retrieving it is a status of "complete". At that point the CoCounsel Legal plugin's `cocounsel-legal:deep-research` skill directs Claude to make this call, where `conversation_id` identifies the research run:

```
legal_research_get_deep_research_report(conversation_id)
```